Environment, team and project are three common bases for dividing a Claude Platform organization into workspaces. Division by environment yields separate development, staging and production workspaces. Division by team or department supports cost allocation and access control. Division by project or product lets the organization track the usage and costs of each one separately, while billing and administration remain centralized.